**Persona and tone in the single-agent-loop-kit audit**

The audit step of Anthropic's single-agent-loop-kit has Claude flag persona and tone instructions when it reads the prompts of subagents, the specialist agents that a router calls. The stated reason is that "the main prompt owns voice". The kit moves a multi-agent system toward one agent loop, and in that loop voice is set by the main agent's prompt. Flagged instructions are written into the plan's "Prompt notes" section for the later fold step.